`voyage-law-2` and `voyage-finance-2` each target one subject area among Voyage AI's embedding models. The former is the domain-specific choice for legal tasks, and the latter is the choice for finance-related tasks. Embeddings are numerical representations of text that allow semantic similarity to be measured. Claude Platform developers obtain them from a provider such as Voyage AI by MongoDB, since Anthropic does not offer an embedding model.